**I'm fairly new to this. When my Zoom WebSocket closes, I figure my own code has to open it again after a short wait. Is that right?**

Yes. For reliable event streams, the `setup-zoom-websockets` skill in the Zoom plugin for Claude recommends implementing automatic reconnection, and its sample waits 5 seconds:

```javascript
function connectWithReconnect() {
  const ws = connectWebSocket();
  
  ws.on('close', () => {
    console.log('Connection lost. Reconnecting in 5 seconds...');
    setTimeout(connectWithReconnect, 5000);
  });
  
  return ws;
}
```

`connectWebSocket()` is the skill's helper that fetches an access token and opens the Zoom socket. The wrapper listens for the `close` event and then schedules itself with `setTimeout(connectWithReconnect, 5000)`. The skill declares `connectWebSocket()` as `async`, so it returns a promise; await its result before attaching the `close` listener.